**Does the server address go inside the toolset struct?**

I'm wiring up Claude's MCP connector in Go and expected to put the URL on `BetaMCPToolsetParam`, since that's the thing in `Tools`. Where does the address live?

**Answer:** It goes in the request's `MCPServers` field. In the Anthropic Go SDK, each MCP server is declared there with a URL and a name, using `anthropic.BetaRequestMCPServerURLDefinitionParam`:

```go
MCPServers: []anthropic.BetaRequestMCPServerURLDefinitionParam{
    {URL: "https://mcp.example.com/mcp", Name: "my-server"},
},
```

The toolset then refers to that server by name, with `MCPServerName: "my-server"`, and the connector needs both pieces. Because the MCP connector is in beta, send the request through `client.Beta.Messages.New` and include `anthropic.AnthropicBetaMCPClient2025_11_20` in `Betas`.